**Updating a child agent after its coordinator exists**

Before changing a subagent on a Claude Managed Agents team (beta header `managed-agents-2026-04-01`), consider which version its coordinator points to. Suppose you create a researcher agent, create a coordinator that delegates to it, and later revise the researcher with `agents.update`. The coordinator was tied to whichever researcher version was current on the coordinator's creation. This tie comes from the `multiagent` roster, passed to `client.beta.agents.create` in the Python SDK as `multiagent={"type": "coordinator", "agents": [...]}`, which pins the version of every child it lists.